An equity research associate has discounted every year of a company's cash, yet his boss wants only a per-share figure and how it compares with the market price. He needs the steps in between.

Anthropic's dcf-model skill, in the model-builder plugin of the anthropics/financial-services GitHub repository, gives Claude an enterprise-to-equity value bridge. PV means present value and FCF means free cash flow:

```
(+) Sum of PV of Projected FCFs
(+) PV of Terminal Value
= Enterprise Value

(-) Net Debt [or + Net Cash if negative]
= Equity Value

÷ Diluted Shares Outstanding
= Implied Price per Share

Implied Return = (Implied Price / Current Price) - 1
```

Terminal value covers the years after the forecast, and net debt is total debt minus cash and equivalents. The associate adds the two present values, adjusts for net debt or net cash, and divides by diluted shares. The last line compares the result with the current stock price.